**Q: What stops Claude Duet from doing something I never asked for?**

Anthropic's safeguard for this is its auto mode classifier, a check that approves the actions Claude Duet takes. Claude Duet is Anthropic's app in which Claude works as a proactive agent, and it keeps working after the user steps away. The classifier isn't unique to this app. Anthropic describes it as the same safeguard that protects Claude and Claude Code from taking steps the user didn't ask for. In addition to the auto mode classifier, Anthropic says Claude Duet is built to check with the user before important actions, although it won't always ask first, such as when running a scheduled task.